# Worked example: attaching a bucket to a newly created workspace

A platform team already uses customer-owned storage for one workspace under Enterprise Frontier Safeguards (EFS, in beta). An engineer writes a fresh script to attach the bucket, known to the Admin API as External Storage, to a second workspace.

**Attempt 1.** The response says that `inference_data_privacy` isn't a valid field. Attach and detach requests give this error when the beta header is missing, and the new script omitted it. While adding it, the engineer confirms the other two conditions for setup requests: the organization has access to EFS, and the access token in use has the `org:admin` scope. Had the same message appeared with access and the header both in place, the next step would have been the Anthropic account team.

**Attempt 2.** A 400 error arrives with `error.details.error_code` set to `grant_required`, and its message says that the workspace isn't approved to use External Storage. The engineer first verifies that an Organization Admin has accepted the EFS and Enterprise Data Controls terms. That is done, so the engineer asks the account team to get the workspace approved.

**Attempt 3.** Sent moments after the approval comes through, the request returns `grant_required` again. A new approval can need a short while to reach the API, so the engineer resends. Only a code that kept returning would justify contacting the account team again.

**Attempt 4.** The attach succeeds.

One similar code never appeared in this run. The attach request can also return `approval_required`, which is about a different approval, the one Anthropic gives for turning off Anthropic Human Review.